**I'm fairly new to security research and a little nervous about poking at a big company's code. Does Anthropic say anything about how it views outside researchers who look for flaws in Claude Code Action?**

It does, in SECURITY.md, the security policy of the anthropics/claude-code-action repository on GitHub. Anthropic states there that the security of its systems and user data is its top priority. It goes on to say: "We appreciate the work of security researchers acting in good faith in identifying and reporting potential vulnerabilities." The appreciation is expressed for researchers who act in good faith, and it covers both finding potential vulnerabilities and reporting them. The policy also opens by thanking people for helping keep the action, and the systems it interacts with, secure.